**I defined a `cancel_order` custom tool and never set a policy on it. What am I getting, and what should I change?**

You are getting `always_allow`, the default for custom tools in Claude Managed Agents (beta). Under it, every call goes to your application with no check. The recommended policy is `auto`, where the server evaluates each call. Pick `always_ask` when you cannot undo the tool's effects, or when end-user text that you relay should not be enough on its own to make the tool run. If a cancellation is permanent in your system, `always_ask` fits. The policy is only half of the job: custom tools execute in your application, so your code has to look at the outcome of each call and run only those that are allowed.